The compared prefix in the Claude API's preserved-thinking check is the record each `thinking` block is verified against: the `system` prompt, the set of `tools` and the earlier messages. A deferred tool that nothing has referenced yet lies outside it. That is why appending an entry with `defer_loading: true` mid-conversation is safe on models such as Claude Fable 5.2 and Claude Mythos 5.2, whereas a regular tool must never be appended. A `tool_addition` block (beta `mid-conversation-tool-changes-2026-07-01`) then announces the new entry.